Open deals need attention in two situations: no next step has been set, or the date for the next step has already passed. In the spreadsheet-style CRM that Claude builds for owners without one, both kinds are gathered by a filter, with no separate data set of their own. Anthropic's Small Business plugin names this view the Queue, and its crm-autopilot skill describes it as the tab of the lightweight CRM that owners really do open.